**Questions about delegation versus a single Claude model**

*When did an orchestrator beat a single model in Anthropic's tests?*
An orchestrator is a frontier model that delegates bulk work to cheaper subagents. It led in two cases only: work bigger than one context window, shown on an internal defect-search benchmark, and routine work with a long cost tail, shown with earlier models on an easy BrowseComp slice.

*Can the cost-tail result be trusted for accuracy?*
It needs your own test. The measurement included only problems that the delegated setup answered correctly on every run, so measure accuracy as well as cost before relying on it.

*Did the delegated setup score highest on defect search?*
No. Claude Fable 5.2 running alone, across `low` to `high` effort, outscored the configuration with Claude Sonnet 5.5 subagents by 3.2 to 7.5 points, at 2.2 to 3.4 times the cost. Against Claude Opus 5.5 alone at `high`, its lead was 1.6 to 5.9 points for 1.5 to 2.4 times the cost.

*How did Claude Fable 5.2 compare with Claude Fable 5.1 there?*
With each model alone at matching effort, the newer one was both cheaper and better. At `high` it gained 6.1 points and saved 21%, at `medium` it gained 3.8 and saved 37%, and at `low` it gained 3.6 and saved 32%.

*Are Claude Haiku 5.5 subagents a good way to cut coding costs?*
Compare them with lower effort first. On an internal coding benchmark on Claude Managed Agents, attaching them to Claude Opus 5.5 at `medium` with a short delegation prompt saved 32% per attempt and lost about 4 percentage points of pass rate (95% interval 1.3 to 7.1). Mixing `low` and `medium` without subagents would give about the same trade.